Cleanup week has arrived at a community radio station, and a volunteer developer plans to strip the reasoning-token allowance out of every Claude API call. Among them are a song-request sorter on Claude Haiku 4.5 and a playlist sequencer on Claude Opus 4.5.

Those two calls should be left as they are. The allowance is `budget_tokens`, part of extended thinking (`thinking.type` set to `"enabled"`), and extended thinking is the only thinking mode that Claude Haiku 4.5 and Claude Opus 4.5 have. Adaptive thinking, the replacement that uses `"adaptive"` and `output_config.effort`, is not available on either one. The right time to delete `budget_tokens` is when a call moves to a model that has adaptive thinking, such as Claude Sonnet 4.6. The sequencer deserves a migration plan, because Claude Opus 4.5 is deprecated; the Model deprecations page gives its retirement date and replacement.